The memory tool entry in a request's `tools` array causes the Claude API to add a memory protocol to the system prompt automatically:

```json
{"type": "memory_20250818", "name": "memory"}
```

Developers don't need to send this instruction. It directs Claude to use the `view` command on its memory directory before doing anything else, to look for earlier progress. It also directs Claude to record status, progress and thoughts in memory while working, and to assume interruption, because the context window might be reset at any moment and unrecorded progress could be lost.